**Q: Claude Code doesn't know our gateway model's ID, and I don't want it compacting based on a guess. Can it wait until the conversation is really too big?**

It can, for a model ID that Claude Code doesn't recognize. Set this variable before you start Claude Code:

```bash
export CLAUDE_CODE_DISABLE_UNKNOWN_MODEL_WINDOW_ENFORCEMENT=1
```

Claude Code then compacts only after the API rejects the conversation with a too-long error that Claude Code recognizes, and no longer compacts to fit the context window it assumed for the ID. The recovery depends on the wording of that error. If your gateway rewrites the error into wording Claude Code doesn't recognize, Claude Code doesn't run the recovery.